**We want to tune how memory stores sync on our self-hosted Claude Managed Agents workers. We're on the `ant` CLI today. Can we stay on it?**

Not if you want to change the sync behavior. The `ant` CLI worker does support memory stores, but it runs them with the default sync settings. Configurable sync belongs to the SDK workers, which exist for Python, TypeScript and Go.

The decision therefore depends on whether the defaults suit you. Memory stores function on both kinds of worker in the Managed Agents beta (header `managed-agents-2026-04-01`), so a team that is happy with default sync has no memory-related reason to leave the CLI. A team that needs its own sync settings, as yours does, should run an SDK worker.